# Troubleshooting: a Claude Tag channel can't reach Google Cloud

**Symptom.** Claude Tag's Google Cloud identity connection refuses a Slack channel's agent, which is Claude's identity in that channel.

**The channel worked before.** Its agent ID may have changed. Deleting and recreating a Slack channel gives the new channel's agent a new ID. The ID can also change when the channel is shared with another workspace in your Enterprise Grid, or stops being shared. Update the provider's attribute condition, the IAM grants and the VPC Service Controls rules that name the agent.

**The conversation is new.** A condition that lists exact subjects turns away any agent that isn't on the list. New channels get their own agents, with exceptions such as a public channel shared across workspaces in an Enterprise Grid. Each group DM has its own agent, and so does each direct message from a member without a Claude account. Add the new subject to the condition. If IAM grants or VPC Service Controls rules name individual agents, add it there as well, even when the condition is the prefix form that admits your whole organization.

**Finding the current subject.** The channel's **Advanced** tab in Claude's admin settings is the first place to look. When it shows no subject, Cloud Audit Logs reveal it after a first exchange. Check that the value begins with your **Subject prefix**, `wimse://identity.anthropic.com/org/<your organization ID>/agent/`, before adding it anywhere.

**Allowed audiences are pinned.** Claude sends the provider's resource name exactly as it was entered in Claude's admin settings, so a pinned audience must have that spelling. Google's default, the provider's own resource name, is the recommended setting, and it works with or without a leading `https:`.